# Five mistaken assumptions about self-hosted Claude Managed Agents and its console

The console here is the webpage that a self-hosted Claude Managed Agents server serves for creating agents and running sessions in a browser.

**"Any Claude developer can start self-hosting today."** Access has to be requested from the Anthropic account team. A person who belongs to a Claude Console organization that already has access signs in to the Claude Console at platform.claude.com and switches to that organization.

**"The server API key doubles as a console login."** The console rejects it. People click **Continue with SSO** and sign in through their identity provider. When the console reports that logging in isn't set up on this server, the fix belongs to an administrator, who sets up sign-in once.

**"Even a quick look requires the full sign-in setup."** For a trial on one machine, the release includes a mock sign-in provider, which takes the place of the administrator's setup.

**"Idle means the agent has nothing left to do."** A session's badge also says **Idle** while a tool call waits for the user. In that case the tool call's card shows **Approve** and **Deny**. The session page updates as the agent works, so look for such a card before concluding that the run is over.

**"Switching off the console switches off the agents."** It removes only the webpage. Add `serve: false` to the `console` section of the settings file, creating the section if the file has none:

```yaml
console:
  serve: false
```

After the servers are restarted, the console is no longer served, and agents and sessions keep working through the API.